**How a deployment's `max_list_cost` is applied**

`max_list_cost` on a Claude Managed Agents (beta) deployment is copied onto every session that the deployment starts. Each of those sessions then has its own hard cap on list cost, which is its consumption priced at public list rates. With the setting below, where `amount` is in cents, each run is held to $20:

```json
"max_list_cost": { "amount": "2000", "currency": "USD" }
```

The value is not a running total. It places no bound on the deployment's cumulative spend across runs.